**Not every content block grows piece by piece (anthropic-sdk-ruby)**

Code that accumulates a stream in the Anthropic Ruby SDK cannot treat all content blocks as text that is appended a little at a time. The contributor guide CLAUDE.md describes two other patterns. In one, used for compaction, a placeholder comes first and a single delta fills it in. In the other, the block needs no deltas at all, because it is delivered whole in the `content_block_start` event.